Four situations stop an AWS request in Claude Tag even though the federated role's sign-in succeeded. The S3 upload may have individually signed chunks, the body may be large and bound for a non-S3 service without a content hash, the target may be a public AWS page, or the hostname may carry no usable region. Reading the text that follows `injection failed` in the error identifies the situation. In all four, the component that couldn't sign the request is Agent Proxy.